A bird-watching journal shows range maps from a remote tool. Now and then its Python backend crashes while reading picture data from something that holds only words.

This happens when the MCP connector (beta; it links the Messages API to remote Model Context Protocol servers) leaves an image out, which is possible even with the `mcp-client-2026-11-21` header. The response carries on, and a `text` block stands where the image would have been. Claude and the developer both get that block. It says that an image was left out, but the wording can change, so matching the sentence is unreliable. Test `type` on the response from `client.beta.messages.create`:

```python
for block in response.content:
    if block.type == "mcp_tool_result":
        images = [item for item in block.content if item.type == "image"]
        if not images:
            print("No map in this result")
```